**Q: Some of our outages cascade through a bunch of services and are hard to explain in a few lines. Does the claude-tag-oncall handoff have any way to handle that?**

It does. The report template for the `oncall-handoff` skill in Anthropic's claude-tag-oncall plugin tells Claude to post a simple mechanism flow diagram when an incident's explanation involves more than two systems. The diagram is boxes and arrows showing what broke, what it hit, what the user saw, and what recovered it. It goes out as its own message with a one-line caption, separate from the incident's block in the report, which stays at four lines.